**Spam prevention in the MCP Registry**

The MCP Registry, the official metadata repository for publicly accessible Model Context Protocol (MCP) servers, uses multiple mechanisms to prevent spam. Namespace authentication requirements make publishers verify ownership of their namespace through GitHub, DNS or HTTP challenges. Character limits and validation restrict free-form fields, with regex validation applied to prevent abuse. Manual takedown lets the registry maintainers remove spam or malicious servers. The registry is in preview, with breaking changes or data resets possible before general availability.